**Two "Union" types for one line of text?**

*Reading a colleague's Go code that messages a Claude Managed Agents session. It uses two long type names ending in `Union`. Is one of them redundant?*

Both are needed, at different depths. A union here is a struct in which you set the `Of...` field for the variant you mean. The outer one, `anthropic.BetaManagedAgentsEventParamsUnion`, is the element type of `Events`, and setting `OfUserMessage` makes the event a user message. The inner one, `anthropic.BetaManagedAgentsUserMessageEventParamsContentUnion`, is the element type of that message's `Content`, and setting `OfText` makes the block text.

```go
params := anthropic.BetaSessionEventSendParams{
    Events: []anthropic.BetaManagedAgentsEventParamsUnion{{
        OfUserMessage: &anthropic.BetaManagedAgentsUserMessageEventParams{
            Content: []anthropic.BetaManagedAgentsUserMessageEventParamsContentUnion{{
                OfText: &anthropic.BetaManagedAgentsTextBlockParam{
                    Text: "Review the auth module",
                },
            }},
        },
    }},
}
```

In the Anthropic Go SDK, that value is the last argument to `client.Beta.Sessions.Events.Send`.